**Which argument field should I scan for secrets in a tool call?**

*Our Inference hooks server checks `input.command` and `input.query`. Are there other keys to add?*

Don't pick keys. Scan everything inside `input`, the arguments object on each `tool_use` block. Inference hooks, available to Claude Enterprise organizations, fix which fields a frame has, but the values a particular tool shows up with are left open. Its `tool_name`, its `input` fields and its `tool_info` values can vary from one Claude product or conversation to another, and they can shift over time. A full scan catches sensitive content whatever label the tool carries. In Python, serializing the object is one way:

```python
import json

def has_match(block, pattern):
    return bool(pattern.search(json.dumps(block["input"])))
```